Why would a tiny edit near the top of a long prompt lose the cache for the whole remainder? Consider a system prompt that includes the output of `Date.now()`: its bytes differ from one Claude API request to the next, and all content positioned after that difference is invalidated. This happens because prompt caching is a prefix match, meaning that the beginning of the request must be identical for the cached content to apply.